A user who wants to cancel an on-chain data collection run already in progress in Tres Finance should be told that `killCommits` exists and offered a handoff, either to the TRES UI or to a different skill. Claude does not perform the cancellation within the skill that started the run, known as a commit, because that task lies outside its scope. The skill in question is `tres-data-collection-commit` from the TRES Finance plugin for Claude Code.